**`$.store` in Anthropic-hosted cloud sessions**

`$.store` is the key-value store that a Claude Code mod (a plugin whose JavaScript hooks can draw in the interface) uses for values meant to outlast a session. In an Anthropic-hosted cloud environment, Claude Code saves this store on the session's VM. As a result, `$.store.get(key)` resolves to `undefined` when the mod saved that key only on a different machine or VM. Each stored value should therefore come with a default at the point where it is read:

```javascript
const saved = (await $.store.get('count')) ?? 0
```